**deploy-preview and deploy-infrastructure in riv2025-long-horizon-coding-agent-demo**

deploy-preview and deploy-infrastructure are two workflows in Anthropic's archived riv2025-long-horizon-coding-agent-demo repository. In the status that its CLAUDE.md gave for 2026-02-26, deploy-preview built the app and deployed it to CloudFront. The deploy-infrastructure workflow built the shared and backend code, ran CDK tests and deployed the stack. The same status list noted that output from the agent subprocess could be seen in CloudWatch, delivered via Python logging/OTEL.